**Q: I keep a rate card, but what I've actually billed has drifted from it over the years. What is Claude supposed to do when a price built from my old jobs disagrees with the card?**

A: Under the proposal-builder skill in Anthropic's small-business plugin, Claude checks the derived price, the one built from comparable past jobs, against your rate card if you have one. When the two are more than about 15% apart, the skill tells Claude to say so and to explain which price it used and why.

The skill gives a practical reason for speaking up: a silent discrepancy is how a shop ends up with two different prices in the market.